A TypeScript setup tool at a marina slip-rental company catches every exception and prints only its first line. When Anthropic's API turned down a request about the company's Amazon S3 bucket, the developer began guessing at causes and editing roles at random.

There is a specific field to read. When the Admin API refuses a request for customer-owned storage, the Enterprise Frontier Safeguards (beta) feature that keeps Sealed Safety Data in your own cloud account, the TypeScript SDK call fails with an error whose text contains the entire response body. Log the full text and find `error.details.error_code` in it. The Python, C#, and Go SDKs report refusals the same way.

With the `ant` CLI, a refused request prints the whole response body, so `error.details.error_code` is visible in the terminal. A 401 error means getting a new `org:admin` token, since it is short-lived.